**`sessions/` in Claude Code**

`~/.claude/sessions/` contains small files for each running Claude Code session, one of which serves to detect concurrent sessions and crashes. Each file is removed when its session exits, and a later session can clear leftovers from a crash when it starts. The files can't tell Claude Code whether a session on another machine or in another container is running. When `~/.claude` is shared among several machines or containers, `claude agents --json` can therefore omit a running session.